**Why a spend limit increase request can be missing from the list**

Suppose a person asks for a higher spend limit and later leaves the organization. A program that then lists requests through the Claude API will not find that person's request in the response. This is expected behavior. Requests from requesters who are no longer members are excluded by `GET /v1/organizations/spend_limit_increase_requests`, the beta organization endpoint named List Spend Limit Increase Requests.